**First Claude project, and I'm about to push it to GitHub. My API key is sitting right in `main.py`, which feels wrong. What do Python people normally do?**

Take the key out of the code before you push. One suggested approach with the Anthropic Python SDK is the python-dotenv package (on PyPI as `python-dotenv`) together with a `.env` file. Put this line in `.env`, with your real key as the value:

```
ANTHROPIC_API_KEY="my-anthropic-api-key"
```

The point is to keep the key out of source control, so leave `.env` uncommitted. The variable name matters: the SDK reads `ANTHROPIC_API_KEY` from the environment by default, so `main.py` can create the client with just `Anthropic()`.